The owner of a regional bakery chain is considering new locations. He can picture things going well, going as expected or going badly, and he wants those futures side by side with their odds counted in.

Scenario planning in the `creating-financial-models` skill, part of Anthropic's claude-cookbooks repository, builds best, base and worst case scenarios. This custom skill for Claude needs three inputs for the job: scenario definitions and assumptions, probability weights for the scenarios, and the key performance indicators to track.

It outputs a scenario comparison table, probability-weighted expected values, a decision tree visualization and risk-return profiles. The table places the cases next to each other, while the expected values take the supplied weights into account.

The skill offers a matching example request: "Develop three scenarios for this expansion project with probability weights".